**Faster to overwrite the new files with my patched ones?**

*Question:* Experienced Compose user here. I changed two lines in a file that came in the old self-hosted Claude Managed Agents archive, and I also wrote one Compose file of my own. Can't I `cp` both into the new release?

*Answer:* Copy only the file you wrote. Files that you added to the old Compose directory go across to the new one, and for your own Compose files, verify that relative paths still resolve there.

The patched file is different. Open the new release's version and redo your two-line change in it, because the old copy would wipe out whatever the new release changed. `.env` and `compose.config.yaml` are the settings files that do get copied.